An IT lead at an accounting firm has already set up the Claude Office add-in to call the firm's own cloud. Now the audit team and the tax team want different tools and skills inside the add-in, and she is looking for guided help to make that happen.

The `/claude-for-msft-365-install:bootstrap` command covers this job. It belongs to the claude-for-msft-365-install plugin in Anthropic's anthropics/financial-services GitHub repository, and it helps admins build a bootstrap endpoint: a service they host that delivers per-user MCP servers, skills and dynamic config to the add-in.

She installs the plugin from the command line:

```bash
claude plugin marketplace add anthropics/financial-services   # if not already added
claude plugin install claude-for-msft-365-install@claude-for-financial-services
```

Then, inside the session, she runs `/claude-for-msft-365-install:bootstrap`. Her part afterward is to host the endpoint and point the add-in at it.